**"If you adapt this lesson" in `k12-lesson-plan-creation`**

"If you adapt this lesson" is the last section of a math plan under Anthropic's `k12-lesson-plan-creation` skill, and it comes after the exit ticket. It names the 2–3 parts the lesson depends on, each as a noun phrase for the part itself, with brief reasoning. Among them is the lesson's central representation, meaning the visual or model students work with, given with a one-sentence why. The plan's rationale lives in this section, after the teaching path.